An HTTP 409 reply while updating a Slack workspace's Claude Tag settings has one endpoint-specific code, `slack_channel_set_up_settings_conflict`. An HTTP 404 reply has two candidates, `slack_channel_set_up_environment_not_found` and `environment_not_found`, which a client tells apart by reading `error.details.error_code` from the response body. All three codes can come from the Claude API's beta Update Slack Workspace endpoint, `POST /v1/organizations/claude_tag/slack_workspaces/{id}`.